**Q: Our Zoom Video SDK service on Linux crashes when large video frames come in. Is there a setting for that?**

There is. The Zoom plugin, a partner-built Claude plugin in the anthropics/knowledge-work-plugins repository, covers crashes with large video frames under memory issues in its Linux troubleshooting guide. Its solution is heap memory mode, which you choose by setting the `videoRawDataMemoryMode` field of the init parameters to `ZoomVideoSDKRawDataMemoryModeHeap`:

```cpp
init_params.videoRawDataMemoryMode = ZoomVideoSDKRawDataMemoryModeHeap;
```

The same guide treats this setting as a routine thing to confirm, since "Using heap memory mode" is one of the items on its quick diagnostic checklist for Zoom Video SDK apps on Linux.